# Worked example: does a Pro subscriber need to upgrade for Claude Code?

Priya signs in to Claude Code with a claude.ai account on the Pro plan. She wants five things: cloud sessions, cloud scheduled tasks, Artifacts, MCP events and the `/big-bets` command. A friend advised her to buy "Max 20x". She works through the list.

**Step 1: items that every plan has.** Cloud sessions, cloud scheduled tasks and Artifacts come with Pro, Max, Ultra, Team and Enterprise alike, so Pro already covers them. The one condition, that cloud sessions need a seat that includes Claude Code, applies on Enterprise and not to her.

**Step 2: MCP events.** Pro, Max and Ultra have this feature. Team and Enterprise do not. Priya keeps it on any of the first three plans.

**Step 3: `/big-bets`.** Here Pro falls short. The command runs on Max, on Ultra and on Team Premium seats. Pro and Enterprise don't have it. A Team Premium seat would give her `/big-bets` but cost her MCP events, which leaves Max and Ultra as the plans that satisfy the whole list.

**Step 4: translate the plan names.** The plan her friend called Max 20x is now named Ultra, and the former Max 5x is now simply Max. Inside Claude Code the two offer identical features.

**Result.** Either Max or Ultra gives Priya all five items, so features don't settle the choice. She compares usage limits and prices at https://claude.com/pricing, and after upgrading she confirms the plan name in her subscription on claude.ai.